**Advice column: "My Claude agent migrates database tables. How do I evaluate it?"**

*The question.* Our internal developer tool is built on Claude. It labels incoming tickets, summarizes pull requests and runs an agent that migrates database tables. I want one big benchmark, and I plan to mock every tool so that it runs safely.

*The reply.* Split the benchmark first. An eval should cover one flow, because ticket labels, summaries and an agent loop each need their own inputs and their own grading. Ask which feature needs a number first. I will assume it is the migration agent.

Next, think about what one case contains. For an agentic flow the prompt may be only part of the input. The environment in which the agent works can come with it, in the form of a container image, a workspace or a path to a docker image. A case might pair "add an index to the orders table" with a workspace holding the repository.

Do not mock everything. The preferred approach runs the real entry point, the code that takes the request and produces the result, and measures real outcomes. Stub a tool only when a real run would be unsafe or irreproducible. That happens when the tool has real-world side effects, such as writing to databases, deleting files or sending emails, or when it relies on live external state that has changed since. Your tool that writes to the production database qualifies. A tool that reads files in the case's workspace does not.

For the stubbed tool you can optionally replay canned results. You then grade the model's tool calls and response text, since the downstream effect never occurs.